Aaliyah, a graduate student in ecology, finds her lab's protocols on shared team sites and its discussions in group chats, all behind the login that her university gave her. She wonders whether Claude can reach any of it.

That login is probably what Claude's Microsoft 365 connector calls a work or school account: one that a company or school issues and that is tied to a Microsoft Entra tenant. Connecting this type of account gives Claude access to four services: SharePoint, OneDrive, Outlook and Teams. SharePoint and Teams, which hold the material Aaliyah cares about, come with this account type. If she isn't sure that her account qualifies, she should check with the university's IT administrator. An admin also needs to set up Microsoft 365 before anyone in the organization can connect.